Claude Desktop gained two new inference providers, according to an entry in Anthropic's changelog dated December 10, 2026. The first is Claude Platform on AWS, and the second is Claude Models on Google Cloud (Anthropic managed). Both choices are for organizations that run Claude Desktop on third-party (3P), the setup in which model inference is routed through a provider that the organization configures. The changelog entry was filed under the IT and admins department.